While reviewing a pull request at a wedding-vendor marketplace, a senior engineer notices that every suspicious mismatch goes into a two-day holding queue. She asks whether any case should skip it.

One case in the Compliance API's Security posture check is flagged for review with no wait. A Look into verdict is normally acted on only when the next run that reads the organization shows it again. The immediate case needs all of these conditions:

- The newest stored activity is `attested`, `changed`, or `renewed`, with Completed (`completed`).
- Its `created_at` is later than the organization's first run, the `evaluated_at` of its first 200.
- On the first run that compares the activity, `attestation` is `null`.
- `status` is `failed` and a `current_value` is present.

The reason for the urgency is that the Security posture page may show a failing check as Passed.